**Q: Who gets billed when an agent reads a web page on self-hosted Claude Managed Agents, and for what exactly?**

You do, through your inference provider. Every time an agent uses `web_fetch`, the tool that reads pages, one model request is added, and the provider charges you for that request.

The extra requests therefore track the number of fetches. An agent that opens four pages while researching a library adds four billed model requests, and one that follows more links from those pages adds another request for each additional fetch. Include these requests when you estimate what enabling web tools will cost.